**Q: I'm new to Claude Cowork and keep hearing that it has its own browser now. What would I actually use that for, and do I have to install something first?**

You use it to hand Claude the web part of a task. Anthropic's examples for Claude Cowork's built-in browser are filling in a form, pulling numbers from a dashboard, and working through a portal that has no connector. There is nothing extra to install: the browser is part of the Claude desktop app and needs no extension and no setup. It also takes nothing from your own browser by default. Nothing is shared from there unless you choose to share it, for example by bringing over your login for a particular site.